**Q: Reading my agent's logs, I see an assistant message with a thinking block and a tool call, then my tool result. With prompt caching on the Claude API, is that thinking block part of what gets stored?**

It is. Prompt caching stores a thinking block along with the tool result that comes after it. In the exchange below, the `thinking` block is cached together with the `tool_result`:

```text
User:      What's the weather in Paris?
Assistant: [thinking] [tool_use: get_weather]
User:      [tool_result: 20°C, sunny]
```

Return the assistant message whole, keeping every `thinking` and `redacted_thinking` block in its original order. Leave the `thinking` setting alone until the turn finishes as well, because changing it between a tool call and its result makes cached messages miss.